**I assumed the `prompt` in a Claude Code hook has to be phrased as a yes/no question. Is that right?**

It doesn't have to be a question. In a prompt hook (`type: "prompt"`, a single LLM call) or an agent hook (`type: "agent"`, a subagent with tool access), two phrasings work. You can write a rule about what to block or allow, such as "Block any Bash command that reads `.env` files". You can also state a condition that must hold, such as "All unit tests pass". A handler using the rule style looks like this:

```json
{
  "type": "prompt",
  "prompt": "Block any Bash command that reads `.env` files"
}
```

Agent hooks are experimental, so their behavior and configuration may change in future releases, and command hooks are preferred for production workflows.